Under best-effort mode, a Messages API retry sent from a `limited` cloud sandbox of Claude Managed Agents (beta, header `managed-agents-2026-04-01`) is spared one failure. The Claude API does not return the 400 fallback credit error, the one containing `cannot be redeemed from a sandbox with restricted network access; retry without it`. Pricing has a condition attached: a retry without an appended assistant message runs at the normal price.